**Q: I run fixed assets for our close. What does the journal-entry-prep skill in Anthropic's finance plugin want checked around the depreciation run?**

Four considerations appear under fixed asset depreciation in the journal-entry-prep skill, which belongs to the Finance & Accounting plugin in Anthropic's knowledge-work-plugins repository on GitHub. Depreciation should be run from the fixed asset register or schedule. New additions should be verified as set up with the correct useful life and depreciation method. The preparer should check for disposals or impairments that require a write-off. Book and tax depreciation tracking should also be kept consistent with each other. As with any entry the skill helps prepare, qualified financial professionals should review the result before posting.